**Q: I heard Harvey, the legal AI company, got Claude running across its platform in less than a month. Is that accurate?**

Yes, according to Anthropic's case study on Harvey. It reports that Harvey integrated Claude across its enterprise platform in under one month and calls that remarkable speed for an enterprise deployment. The case study credits the pace to Harvey's technical capabilities and to Anthropic's support throughout the process. On early reception, Niko Grupen, Harvey's Head of Applied AI, said: "Initial feedback from beta testers has been quite strong." That remark concerns initial feedback from Harvey's beta testers, and it is Grupen's own characterization.